# Worked example: taking inventory of 45 Amazon S3 storage destinations

Suppose an organization has registered 45 customer-owned Amazon S3 buckets for Enterprise Frontier Safeguards (EFS), a beta feature, and wants to sort them by lifecycle stage. The Admin API lists them, using the credentials for setting up customer-owned storage.

**With default paging.** The first request is:

```
GET /v1/organizations/external_storage
```

It returns the 20 newest buckets, because results are ordered newest first and a page holds 20 by default. The response's `next_page` value goes into the `page` query parameter of the following request:

```
GET /v1/organizations/external_storage?page=<next_page value>
```

Covering 45 buckets this way takes three pages, of 20, 20 and 5.

**With a larger page.** The `limit` query parameter allows up to 1,000 results per page, so all 45 fit in one response:

```
GET /v1/organizations/external_storage?limit=1000
```

**Sorting the results.** A bucket's `status.type` places it in one of four groups.

| `status.type` | What it says about the bucket | Claude Console label |
| --- | --- | --- |
| `active` | One or more workspaces are set to use it | Active |
| `available` | It is activated, but no workspace uses it | Ready |
| `draining` | A workspace used it once, and none does now | Draining |
| `pending_configuration` | It is registered and awaits activation | Needs setup |

**Splitting the `draining` group.** None of the four values is named after deletion. A `draining` status has an extra field, `removal_started`, that is `true` once a delete has begun. The Claude Console shows those buckets as **Deleting**, meaning that Anthropic is finishing the delete and the destination can't be used.